A results file for a Claude API prompt comparison may already contain a summary number, and copying it into a report is tempting. Don't rely on it. Go back to the individual rows, collect each case's `grade`, and calculate the score independently, then report the figure you derived. This check is known as making the headline recompute from raw rows, where the headline is the one score that gets reported for the eval (the graded set of test cases).